A student building a currency-conversion helper sends only the exchange rate back to Claude after running the lookup, and cannot work out how the requests should be assembled.

With thinking and tools on the Claude API, the exchange runs in three stages:

1. Turn 1 sends the tools configuration and the user message. Claude returns thinking, a text response and a tool use request.
2. Turn 2 resends every block from turn 1, including the unmodified thinking block with its signature, and adds the `tool_result` holding the rate. Claude replies with text only, unless interleaved thinking (thinking between tool calls) is enabled.
3. Turn 3 carries forward the earlier inputs and the previous output, and adds the next `user` turn, such as a question about another currency.

The student's mistake is in stage two, where the rate must travel with all of the first turn's blocks.